A design assistant built on the Claude API has a browsing mode and an editing mode. The developer swaps in a different list of tools at each switch, and the prompt cache goes cold every time.

A request renders in the order `tools`, then `system`, then `messages`. Tools occupy position 0, and caching matches the exact prefix, so adding, removing or reordering a single tool mid-conversation invalidates the entire cache.

The tool set should stay fixed for the whole conversation. Modes can be handled in either of two ways: give Claude a tool that records the mode transition, or pass the current mode as message content. Both leave the front of the prompt unchanged.

Order needs attention too. The developer should serialize the tools deterministically, sorted by name, so that the same tools always render the same way from one request to the next.